**Swapping keys in a plugin or connector reader**

Replacing the Compliance Access Key in a Claude Enterprise script can change what its Plugins API and Connectors API reads must include. If the new key is restricted to one organization, only that organization's data is reachable. If the new key has no organization of its own, each read has to say which organization it means. This holds equally for the beta Connectors API, which isn't available with HIPAA readiness enabled. The place to name the target is the `organization_id` query parameter.